`/mnt/session/uploads/` is the uploads directory of a Claude Managed Agents (beta) session, and every `mount_path` on a file resource is rooted beneath it. Take this Python resource entry:

```python
{"type": "file", "file_id": file.id, "mount_path": "/data.csv"}
```

Although the value begins with a slash, it does not point to the root of the sandbox. The agent reads this file at `/mnt/session/uploads/data.csv`, and `/data.csv` is the wrong place to look for it.